**Replacing a home-made encryption layer**

To decide for herself which key guards stored content, a developer of a language-tutoring app sketched a script that would encrypt every lesson transcript directly with her cloud key. For data that Anthropic stores, Claude Platform has a built-in option: customer-managed encryption keys (CMEK).

CMEK works in two layers. Anthropic encrypts and decrypts the stored data with its data keys. Her key encrypts those data keys, a step called wrapping. The design is known as envelope encryption, and in it her key never encrypts a transcript itself. When Anthropic needs to write or read data, it asks her key management service (KMS) to wrap or unwrap a data key. Her key protects only data written after it takes effect, and which data it protects depends on the product.